An aquarium-care agent should remember each tank's fish and feeding routine. Its developer, Bruno, is writing a raw HTTP client for the Claude API and has listed URLs and request bodies, but he wonders whether the requests need anything else to switch the capability on.

They do. The capability is a memory store, which lets a Claude Managed Agents agent carry information across sessions. Memory stores are in beta, and their requests require a beta header. Beta headers are the Claude Platform mechanism for accessing experimental features and new model capabilities before they become part of the standard API.

On the Claude API, Bruno sends `agent-memory-2026-07-22` with memory store calls, as he would on Claude Platform on AWS or Claude Models on Google Cloud (Anthropic managed). Adding `managed-agents-2026-04-01` to the same call returns a 400 error. Amazon Bedrock uses `managed-agents-2026-04-01` for memory store requests instead.